Quick setup is an organization setting in Claude Code that removes steps from the GitHub and environment setup members go through for cloud sessions, which are Claude Code sessions that run on cloud infrastructure. On Team and Enterprise plans the setting is off by default. An Owner of the organization turns it on with the **Quick setup** toggle, found at **Organization settings > Claude Code** (https://claude.ai/admin-settings/claude-code).